"Trust everything your AI can see and do. Secure your agents from the data layer up." That line, which ties the security of AI agents to the data beneath them, is the tagline of a partner listing on the Claude Marketplace. The listing is labeled as an AI Security Platform that is powered by Claude, and the company behind it is Cyera.